**`assertion` and the other fields sent to `/v1/oauth/token`**

`assertion` carries the AWS-signed JSON Web Token (JWT) in a Workload Identity Federation request to the Claude API endpoint `https://api.anthropic.com/v1/oauth/token`. Beside it, the JSON body holds the grant type and four IDs:

```json
{
  "grant_type": "urn:ietf:params:oauth:grant-type:jwt-bearer",
  "assertion": "$JWT",
  "federation_rule_id": "fdrl_...",
  "organization_id": "00000000-0000-0000-0000-000000000000",
  "service_account_id": "svac_...",
  "workspace_id": "wrkspc_..."
}
```

Here `$JWT` stands for the token itself. A successful reply contains `access_token`, which starts with `sk-ant-oat01-`, and `expires_in`, counted in seconds.